"Or enable thinking" closes both Claude API 400 errors about effort with thinking off, and the phrase refers to adaptive thinking. A request follows that advice by leaving out `thinking` entirely or by sending:

```json
"thinking": {"type": "adaptive"}
```

The companion phrase in the same messages, "thinking is disabled", is broader than the `"disabled"` type. It also covers `"between_tools"`, the value that Claude Sonnet 5.5 takes in place of `"disabled"` to skip thinking before it responds.